**Q: I've been putting a full paragraph under each choice when my Claude Code command asks the user something, since more context helps people decide. That's the recommended approach, isn't it?**

No. The command-development skill of the plugin-dev plugin (anthropics/claude-plugins-official) recommends, in its interactive-commands reference, keeping each option description to 1-2 sentences. This applies to AskUserQuestion, the tool a slash command uses to present choices, where every option has a `label` and a `description`.

Your goal is the right one, because the description exists to help the user make an informed decision. In that short space it should explain what the option means and mention key benefits or trade-offs. One of the reference's examples does it in four words:

```typescript
{
  label: "JWT",
  description: "Stateless, good for APIs"
}
```